`call-followup-email` is a skill in the RingCentral plugin for Claude, the marketplace plugin for RingCentral phone and Team Chat. It turns a recent RingEX phone call into a drafted follow-up email, and sending that email is optional. To do this, the skill pulls the call from the user's RingEX call history, then resolves who was on the other end and what their email address is.